**Q: I put "Starting export" in `statusMessage` when my MCP server returns the task, but `/tasks` in Claude Code never shows it. Bug?**

That is the intended behavior. The `/tasks` view in Claude Code shows the `statusMessage` from your server's latest `tasks/get` response, not from the first task answer to `tools/call`. Since Claude Code sends `tasks/get` right after your task answer, put the text there.

Keep including it on each poll, too. The field is optional, and a `tasks/get` response that omits it clears whatever was displayed. Finally, a status message from Claude Code itself, such as `reconnecting…`, can take the place of yours in the task's entry.